Hana's cleanup script for a media company crashes before it sends any request. She wants to inspect one cert and then put it away, and she wrote both calls with the parent's identifier and the cert's identifier side by side as plain arguments.

She is working with tunnel certificates, a beta resource of the Anthropic Python SDK at `client.beta.tunnels.certificates`. Both `retrieve` and `archive` have the signature `(certificate_id, *, tunnel_id)`. The certificate's identifier comes first, and the `*` makes `tunnel_id` keyword-only.

```python
# client: Anthropic Python SDK client
certs = client.beta.tunnels.certificates
cert = certs.retrieve(certificate_id, tunnel_id=tunnel_id)
cert = certs.archive(certificate_id, tunnel_id=tunnel_id)
```

`retrieve` calls GET /v1/tunnels/{tunnel_id}/certificates/{certificate_id}. `archive` calls POST /v1/tunnels/{tunnel_id}/certificates/{certificate_id}/archive. The URL puts the tunnel first, which is the reverse of the Python signature. Either method hands back a `BetaTunnelCertificate`.